**Why correcting only the session leaves the problem in place**

Fixing a stale web tool setting on one session repairs that session, while new sessions need the agent to carry the correction as well. For that reason, recovery in the Claude Managed Agents beta touches both. The developer first corrects the `web_search` or `web_fetch` setting by updating the session's tools, then makes the same change on the agent. The session does not retry by itself after it emits `session.error` and returns to `idle`, so the developer continues it by sending a new `user.message`.